During online yoga classes, students keep turning their cameras on and off, and the studio's developer, Mei, wants the instructor's grid to follow those changes. In the Zoom Video SDK, the `peer-video-state-change` event fires whenever another participant's video switches on or off, and its payload carries `action` and `userId`. The Video SDK skill of the partner-built Zoom plugin (anthropics/knowledge-work-plugins) handles it this way:

```javascript
client.on('peer-video-state-change', async (payload) => {
  const { action, userId } = payload;
  if (action === 'Start') {
    const el = await stream.attachVideo(userId, VideoQuality.Video_360P);
    container.appendChild(el);
  } else {
    await stream.detachVideo(userId);
  }
});
```

When `action` equals `'Start'`, the handler attaches that participant's video and appends the returned element to `container`, the grid on Mei's page. For any other value it detaches the video. `stream` is the SDK's media stream, and `VideoQuality` comes from `@zoom/videosdk`.